**Bash permission rules and output redirection in Claude Code**

Bash permission rules in Claude Code began supporting output redirections during matching in version 1.0.123, released on September 23, 2025. As an illustration, take this rule:

```
Bash(python:*)
```

From that version it matches a command that sends its output to a file with `>`, such as:

```
python script.py > output.txt
```